An analytics startup calls Claude through a cloud platform's SDK client and has its own middleware that logs outgoing requests. The logs show each first attempt, yet the retries sent after Claude declines are missing.

Registration order explains the gap. The beta refusal fallback middleware in the Claude SDKs resends a refused request with entries from a fallback list, and each such retry travels only through middleware registered after it. The startup's logger was registered earlier, so retries bypass it. Placing the logger after the fallback middleware lets it see them.

Where the fallback middleware is registered matters too. It belongs on the client, because that way it receives the request before the cloud platform's client rewrites it. The working arrangement is the fallback middleware on the client, followed by anything that must observe retries.